Three is the most times Claude Code will tell a subagent that its report didn't arrive and that it should try the delivery call again. After continued refusals the subagent finishes with no report sent through that tool, and a note explains this to the waiting conversation. The sequence starts when a `PreToolUse` hook, which runs before a tool executes, returns `permissionDecision: "deny"` for a `SubagentHandback` call.